Each Monday, a sales operations manager named Gwen repeats to Claude in Slack where the weekly reports are stored and that it already has permission to open them. Her admin linked Google Cloud weeks ago, and she is tired of retyping the explanation.

After a Google Cloud identity is connected in Claude Tag, Claude also needs to know what the identity is for. That belongs in the custom instructions of the scope where Claude uses it. A line like this names the API, the host and the bucket, and says that access exists:

```text
Use the Cloud Storage JSON API at storage.googleapis.com to read the bucket example-reports. Google Cloud access is already set up.
```

Gwen's team replaces `example-reports` with their own bucket. The host in the line must be under the connection's **Allowed hosts**, and the connection's bundle must apply to her channel.